**Cleanup in the Claude Cookbook Managed Agents production tutorial**

The Claude Cookbook tutorial on production setup for Claude Managed Agents, published April 8, 2026, ends with a cleanup written for the Anthropic Python SDK's `beta` namespace. It first calls `wait_for_idle_status(client, session.id)`, a helper from the cookbook's own `utilities` module, to wait until the session is idle. Then it archives the session, the environment, the agent, the vault credential and finally the vault, the resource that holds the end user's credential.

```python
from utilities import wait_for_idle_status

wait_for_idle_status(client, session.id)
client.beta.sessions.archive(session.id)
client.beta.environments.archive(env.id)
client.beta.agents.archive(agent.id)
client.beta.vaults.credentials.archive(credential.id, vault_id=vault.id)
client.beta.vaults.archive(vault.id)
```